The post-tool-call sync is how a self-hosted Claude Managed Agents worker (beta) keeps memory stores current while a session runs. No timer is involved. Each time a tool that runs in your sandbox is called, for example `read`, `bash` or a custom tool, the worker afterwards checks whether the sync interval has passed since its last sync, and syncs if so. The call counts even when it leaves memory alone. A sync moves data both ways: memories changed in the store are written to disk, and files the agent changed are uploaded.